**Q: I ran the StockPilot evals several times during the workshop. Am I right that the submission uses my latest starter run as the final score?**

Yes. The submit-solution skill, which instructs Claude on submitting StockPilot workshop solutions in the GitHub repository anthropics/cwc-workshops, reads the most recent `evals/reports/*/starter.json` file:

```bash
ls -t evals/reports/*/starter.json | head -1 | xargs cat | python -c "import json,sys; d=json.load(sys.stdin); print(f'{d[\"score\"]:.0%}')"
```

Here `ls -t` sorts the report files newest first and `head -1` keeps the first of them. The Python one-liner loads that JSON report and prints its `score` field as a percentage with no decimal places. The resulting figure is used in the commit message and in the "Final eval score" line of the pull request body.